**Content annotations in the MCP specification**

Content annotations in the Model Context Protocol (MCP) specification declare a piece of content's intended audience and priority. The roadmap last updated 2026-11-16 says that applying them to tool results and resources could resolve the visibility confusion described in SEP-2200, a Specification Enhancement Proposal. Most implementers, however, haven't adopted the annotations and may not be aware of their purpose. If they turn out not to be useful, the maintainers say deprecation should be considered. No outcome is committed.